Subtitles for conference talks come from a translation service that just moved to Claude Haiku 5.5. Its developer planned to let the API itself retry declined segments on a second model within one request.

That approach is server-side fallback (beta), and it doesn't work for Claude Haiku 5.5. When this model returns a classifier refusal, a response whose `stop_reason` is `refusal`, two routes remain. Client-side fallback (beta) is one setting on the SDK client, and each retry is another request. The other route is retry code of your own, shown here in Python, where `other_model` holds the second model's ID:

```python
response = client.messages.create(
    model="claude-haiku-5-5", max_tokens=1024, messages=messages
)
if response.stop_reason == "refusal":
    response = client.messages.create(
        model=other_model, max_tokens=1024, messages=messages
    )
```

The retry targets a different model because the same model usually declines the same request again. A Claude Haiku 5.5 refusal also carries no fallback credit.